A team comparing two prompts on the Claude API can get confident-looking scores that point the wrong way. The harness may count infrastructure errors as failures, or treat a missing answer as a negative one. The ground truth may be reachable, or the gold (reference) answers may come from one of the compared models. Train and test cases may have been divided by score, the noise floor may exceed the effect being sought, or the judge that grades outputs may be non-deterministic. An eval health audit, the soundness check on such a test suite, ranks these seven as its most severe defects.